A north star, in Anthropic's June 24, 2026 article "Building effective human-agent teams," is an ambitious, wide-reaching goal that helps a team decide which tasks and workstreams are the right ones. Setting one is the article's Lesson 3, and its purpose is to make AI agents more proactive. The article says that at Anthropic humans always set the north star: they discuss, debate and document it, and they ground it in the company's mission and business goals.